Which fields can be skipped? A craft brewery's developer asks this while writing a small helper that builds the description of a remote keg-tracking tool server for Claude requests.

The helper is producing a server definition for the MCP connector, a beta Messages API feature for reaching remote Model Context Protocol (MCP) servers. A full entry in the `mcp_servers` array looks like this:

```json
{
  "type": "url",
  "url": "https://example-server.modelcontextprotocol.io/sse",
  "name": "example-mcp",
  "authorization_token": "YOUR_TOKEN"
}
```

All four values are strings. Three are required: `type`, `url` and `name`. The helper can hard-code `type`, because `url` is currently the only supported value. The `url` field must start with `https://`, and `name` must be unique and referenced by exactly one `mcp_toolset` in `tools`. Only `authorization_token` is optional, so the helper adds it when the keg server requires an OAuth token and omits it otherwise.